To make two lists line up, a developer at a food delivery company inserts invented rows into the table that holds real audit events. A month later, nobody can tell which rows Anthropic sent and which the script made up.

The daily Security posture check for Claude Platform's Compliance API handles such gaps with placeholders. The check compares the attestation activities that a SIEM (security information and event management) store has saved from the Activity Feed with the current results of the Security posture endpoint. The feed can deliver late and the endpoint keeps no history, so either side can show a change that the other does not. A placeholder stands in for whatever one of the two lacks. It is kept apart from the stored activities, so the developer should move the invented rows out of the event table and hold them separately.